An onboarding tool that Kofi is building needs several things from the client before it can finish a call. His first sketch was an improvised list of questions with answers matched by position.

SEP-2322, the Model Context Protocol (MCP) proposal for Multi Round-Trip Requests created 2026-02-03, defines structures for this. `InputRequests` represents one or more server-initiated requests to send to the client, such as elicitation (asking the user) or sampling requests. `InputResponses` represents the client's responses to them. Each is a map with string keys:

```typescript
export interface InputRequests {
  [key: string]: InputRequest;
}

export interface InputResponses {
  [key: string]: InputResponse;
}
```

Kofi's server puts requests in the first map, and the client returns answers in the second under the same keys. The SEP is Final and a historical record; the current MCP specification is authoritative.